**Q: Trying to archive an MCP tunnel in the Claude Console. It's not in the list. Why?**

Check which workspace is selected. MCP tunnels on Claude Platform, the research preview feature for reaching MCP servers in your private network, are workspace-scoped: each tunnel belongs to the workspace that was selected in the Console when someone created it.

On the MCP tunnels page (`platform.claude.com/workspaces/default/resources/mcp-tunnels`), use the workspace picker in the sidebar to switch to the workspace that holds the tunnel. From there, open the tunnel's row menu and select **Archive**. If the workspace is correct and the tunnel still doesn't show, filter the list by **Archived** or **All** to see whether it has already been archived.